**Q: Am I right that the brand-review skill in Anthropic's marketing plugin gives legal concerns their own place in the report?**

A: Yes. The brand-review skill, part of the marketing plugin in Anthropic's knowledge-work-plugins repository, tells Claude to list any legal or compliance concerns separately, under the heading Legal/Compliance Flags, and to include recommended actions. It is the last of the review's four parts, after Summary, Detailed Findings and Revised Sections. The skill's description mentions screening for unsubstantiated claims, missing disclaimers, and other legal flags as one of its uses. Content that contains compliance risk also meets the skill's definition of High severity.